Monitoring 1,000+ diseases is one stated purpose of a yearly set of 160+ lab tests described on the Claude marketplace. The same tests are also said to help uncover possible causes of unexplained symptoms and to create "a roadmap for feeling your best." Both numbers and all three purposes come from the Function Health listing, which says that these tests are included with Function.